**Q: Our federation rule was created without any error, yet token exchange is rejected. Surely creation would have failed if the service account couldn't use that workspace?**

Creation would not catch it. The Claude API's beta `POST /v1/organizations/federation_rules` endpoint does not check workspace membership. That check happens at token exchange: each call resolves one enabled workspace, and the exchange is rejected unless the rule's target service account is a member of that workspace. The service account counts as an implicit member of the default workspace, so look at membership when the resolved workspace is any other one.

The check applies to rules enabled through `workspace_ids` or `applies_to_all_workspaces`. Rules that carry only the legacy `workspace_id` binding do not enforce it.